What happens in Claude API latency optimization if the question of extra spending goes unanswered? The work proceeds on the assumption that total cost per task must stay at or below today's level. Paid options such as keep-alives or fast mode may then fall outside what is allowed, yet their prices are still useful for a later decision, so they are reported as options above the cost limit. This assumed limit is called "no extra cost".